`ISettingService` is the route to detailed statistics, such as latency and packet loss, in the Zoom Meeting SDK for Windows. An app creates it with `CreateSettingService(&settingService)` and then calls `GetStatisticSettings()` on it, which returns an `IStatisticSettingContext*`, the object that answers the statistics queries. The Zoom plugin's service quality example null-checks both pointers before using them:

```cpp
ISettingService* settingService = nullptr;
CreateSettingService(&settingService);

if (settingService) {
    IStatisticSettingContext* statsSettings = settingService->GetStatisticSettings();

    if (statsSettings) {
        ASVSessionStatisticInfo videoInfo;
        statsSettings->QueryVideoStatisticInfo(videoInfo);
    }
}
```